The `mcp-client-2026-09-15` beta, which pins a remote server's tool list for Claude's MCP connector, is available on the Claude API and Claude Models on Google Cloud (Anthropic managed). On other platforms, set `thinking.block_binding.prefix_mismatch_behavior: "drop_block"`. That setting requires the beta `thinking-binding-controls-2026-08-01`, where the platform offers it, and it drops the thinking blocks affected when the MCP server's tools change.